An associate who has prepared several first-time coverage reports already knows which step she needs and would rather skip any menu or clarifying question about where to begin. How should she phrase the request?

She should name the task. The initiating-coverage skill, part of the equity-research plugin in Anthropic's anthropics/financial-services repository, splits an initiation report into five numbered tasks and tells Claude to act right away when the user specifies one. Its example reads:

```
User: "Use initiating-coverage, Task 1 for Tesla"
Response: ✅ Execute Task 1 immediately
```

Task 1 is Company Research, which needs only a company name or ticker. The question about which task to start with is for broader requests, such as asking for an initiation report or the full pipeline. Naming a task does not remove the skill's rule that prerequisites are verified before any task starts.